A developer at a used-book marketplace is scheduling a migration and assumes that the company's new encryption key will sweep back over two years of Claude chats and project files. He has penciled in a task called "wait for old data to convert."

That task can be deleted, because customer-managed encryption keys (CMEK) on Claude Enterprise do not reach backward. The key takes effect up to a day after it is added, and data written before that point stays encrypted with Anthropic's key.

Search indexes have their own rule. Content indexed before the key takes effect remains under Anthropic's key until that content is updated or deleted, and revoking the marketplace's key does not lock it. Chats and project files added or updated after the key takes effect are indexed under the marketplace's key.